**How to prepare Claude Code for work that nobody is watching**

Unattended sessions have no one present to notice a stall or a failure. Four changes from Claude Code 2.1.305 (October 20, 2026) and 2.1.307 (October 21, 2026) matter for them. The first two concern the self-hosted runner specifically.

1. **Time your checkout hooks.** Version 2.1.307 changed the self-hosted runner so that a checkout hook is stopped after 30 minutes by default, and the stop fails the session's setup. If a hook needs more time, raise `--checkout-hook-timeout-min` or set it to `0`.

2. **Look for the certificate warning.** The self-hosted runner builds a certificate file for Anthropic-managed git. Version 2.1.307 made that file filter its trusted certificates as the Claude Code CLI does. A line marked `[runner:warn]` reports how many certificates were left out.

3. **Let retry mode see a lifted limit.** `CLAUDE_CODE_RETRY_WATCHDOG` is Claude Code's unattended retry mode. Version 2.1.305 added a companion variable, `CLAUDE_CODE_RETRY_WATCHDOG_USAGE_LIMIT_RECHECK_MS`, so that this mode notices when a usage limit has been lifted ahead of its reset.

4. **Know the retry count for bad tool calls.** Version 2.1.307 improved recovery when a tool call cannot be parsed. Claude Code retries the call up to twice. If those retries do not succeed, the turn ends with an error, so an unattended job should still be ready for that outcome.